**One cause of a lost cache in the middle of an agent task**

Suppose an agent loop on Claude Platform has been reusing its cached prompt prefix, and the cache is invalidated halfway through the task. Check whether the code altered the loop's shared token allowance at that point. This allowance, visible to the model as a countdown, is called the task budget, and a mid-task change to it invalidates the prompt cache. Keeping the value fixed for the whole task removes that cause.